**Troubleshooting: a Claude Managed Agents bill is higher than expected**

*First, check who bills the sessions.* Among partner-operated cloud platforms, only Amazon Bedrock offers Claude Managed Agents. On Bedrock the bill comes from AWS, and Anthropic's Claude Managed Agents rates are not the ones to compare against. The checks below assume Anthropic's rates.

*Runtime grew while a tool call was waiting for me.* A session that is `idle`, waiting for a message or a tool confirmation, accrues no runtime. With async tools, though, the session keeps its `running` status while other work carries on, including when one call needs your answer. That time is billed.

*Token prices look 10 percent too high.* Look at the agent's `model.inference_geo`. A value of `"us"` means that the session's tokens are charged at 1.1x the standard rates. This is the data residency multiplier, the one that also governs US-only inference on the Messages API.

*Token prices look like a premium rate.* Look at `model.speed`. Setting it to `"fast"` brings fast mode premium pricing to the agent's sessions.

*The same text now counts as more tokens.* A tokenizer is what splits text into the tokens that a model processes. Claude 4.7 and later models, along with Claude Mythos Preview (`claude-mythos-preview`), have a newer tokenizer that yields approximately 30 percent more tokens for identical text than earlier models do. An estimate made on an earlier model will come out low. Run the request through Token counting with the ID of the model that you now use to get its count.